Debugging a page through its logs saves Claude from taking one screenshot after another: the failed request explains the spinner, and the script error explains the button that ignores clicks. The logs need filtering first, though. They are page-controlled and frequently include secrets, tokens in request URLs among them, so your executor should strip credential-like values that shouldn't enter Claude's context and cut overly long entries. In the browser use tool (`browser_toolset_20260801`) on the Claude API, these logs come from the optional, disabled-by-default members `read_network` and `read_console`.